**Two checks before upgrading a Go project to API version `2026-10-21`**

First, confirm the project's Go version. The Anthropic Go SDK release that uses Claude API version `2026-10-21` needs Go 1.25 or newer, so a project on an older toolchain must update Go too. Second, search the codebase for two identifiers that this release removed from its Bedrock and Vertex packages: `bedrock.DefaultVersion` and `vertex.DefaultVersion`.